A real estate firm sends several hundred contracts through an agent-driven batch review. The developer worries that a problem with one document could sink the whole batch, or that the document could drop out of the report without anyone noticing.

The review uses dynamic workflows in Claude Managed Agents (beta), in which the agent writes a workflow and starts a run of many agents. The workflow comes from what the agent's prompt says, so failure handling can be requested in the system prompt:

```text
One agent failing must not fail the run. List a contract whose agent failed as not covered.
```

The first sentence asks for the run to continue when an individual agent fails. The second asks for the affected contract to appear in the results as not covered, so the firm can see the gap. For another domain, the developer swaps "contract" for the relevant kind of item.